Before a business process is redesigned, its present form gets recorded: each step, each decision point and each handoff, together with who performs the work and how much time every step takes. Manual steps, approvals and waiting times are noted as well. Anthropic's Operations plugin asks Claude for this record in step 1 of its `process-optimization` skill, under the heading "Map Current State".